**Briefing: External and Internal AI Risk in Anthropic's CISO Guide**

**Author and subject.** Jason Clinton, Deputy CISO at Anthropic, wrote "Zero risk isn't the job: a CISO's guide to agentic AI" to share his team's lessons from adopting agents and the framework they built for assessing agent risk. He separates external risk from AI from internal risk, and the guide concentrates on internal risk.

**External risk.** Clinton says AI is collapsing the time between a vulnerability existing and a working exploit. When he wrote, Anthropic expected that in the coming months AI models would find vast numbers of bugs that had sat unnoticed in code, sometimes for years, and chain them into working exploits. He reported that frontier models such as Claude Mythos Preview and Claude Mythos 5 were already finding serious vulnerabilities that years of human review had missed, including in OpenBSD, the Linux Kernel and Mozilla Firefox. Anthropic treats this topic in a separate document, "Preparing your security program for AI-accelerated offense."

**Internal risk.** Clinton highlights two concerns while noting that many others exist:

- **Data leaks.** For many organizations, the most likely threat vector for agentic systems is a leak made possible by connecting disparate systems through personal agents with insufficient oversight.
- **Prompt injection.** An attacker hides instructions inside content the agent reads, and the agent follows the attacker instead of the user. Any agent that touches untrusted content could be exposed, depending on how robust the model's defenses are.

On injection, Clinton's assessment is that models are getting meaningfully better at resisting it as they grow more capable. Attack success rates keep falling, but they are not zero.